**Briefing: The Guardz plugin for Claude**

**What it is.** Guardz is a plugin listed in the Claude marketplace at claude.com/marketplace/plugins/guardz. It brings the Guardz security data of a user's clients into Claude. The listing's one-line summary reads: "Prioritize client security risks, investigate incidents and prepare client updates with live Guardz data".

**Whose data it covers.** The plugin works across a client portfolio, meaning the full set of clients whose security the user looks after.

**What a user can examine.** Three kinds of review are available across that portfolio:

- reviewing security posture, the overall state of a client's security
- searching for incidents and issues, and investigating them
- exploring enrolled devices and affected users

**What the listing says it helps with.** According to the Guardz listing, the plugin supports both analysis and writing. On the analysis side, it helps users identify which clients need attention and spot recurring security risks. On the writing side, it helps them draft three kinds of document:

- client updates
- incident recaps
- quarterly business reviews

The listing states that this work uses live Guardz findings.

**How the parts relate.** The three aims in the summary line correspond to the longer description. Prioritizing risks matches identifying the clients that need attention and the risks that recur. Investigating incidents matches the search and investigation of incidents and issues. Preparing client updates matches the drafting of updates, recaps and quarterly reviews.